**Q: I work in FP&A. Which of the examples Anthropic shows for Claude are closest to my job?**

A: The Claude product overview page has three illustrative finance tasks, each labeled "Opus High." In the first, Claude reads Dunhollow's Q3 earnings transcript and 10-Q, extracts guidance and key KPIs, builds a comps table (a comparison against peer companies, five here) in Microsoft Excel, and puts it behind a PowerPoint slide. In the second, it maps two differently shaped regional actuals exports, NA and EMEA, converts EMEA at the July average of 1.088, and consolidates them with three variances flagged. In the third, after confirming that v3 is the headcount plan of record, it opens headcount-plan-v3.xlsx and re-phases the H2 budget in Excel, flagging every cell it touched.